# Design Note: Old Code, New Configuration in Claude Code Evals

A Claude Code eval replays a real task to test the agent's configuration. In the design from Claude Academy's AI-native SDLC playbook, a platform engineer picks 20 to 50 tasks out of recent work, records the expected or accepted outcome of each, and writes each one as a prompt plus checks such as passing tests, clean lint, unchanged behavior, and followed policy.

**The eval file.** An eval is JSON, for example `evals/status-no-pii-in-logs.json`, with these fields:

- `name` identifies the eval, and `source` notes where it came from.
- `from` holds the last commit before the merged pull request behind the eval, so every run starts on the code as it stood then.
- `prompt` is the task given to Claude Code.
- `may_change` names the folders a run may change.
- `checks` lists objects with a `name` and a `run` command, such as `make test`, `make lint`, or a policy script. The command `! git diff HEAD -- claims-api/tests | grep '^-[^-]'` confirms that no line was removed from existing tests.

**The scratch checkout.** The loop builds a working tree per eval, where `$eval` is the file's path:

```bash
cp -r evals /tmp/evals   # once, before any run

git worktree add -q --detach /tmp/run "$(jq -r '.from' $eval)"
rm -rf /tmp/run/evals /tmp/run/.claude
cp -r CLAUDE.md .claude /tmp/run/
git -C /tmp/run add -A && git -C /tmp/run commit -q --allow-empty -m "configuration under test"
```

The code comes from the `from` commit, while CLAUDE.md and `.claude/` come from the branch being tested. The agent therefore works on old code under new configuration.

**Keeping checks separate.** With `evals/` deleted from the checkout, a run does not come across the checks that will judge it. Grading reads from `/tmp/evals`, the copy taken before any run began.